**Question:** Okay, so I've wired up a search tool for my big tool library, but how is Claude supposed to know *when* to reach for it? Is there wording I can borrow?

**Answer:** The tool's own `description` field carries that guidance. The Claude Cookbook's Python recipe "Tool search with embeddings" (November 24, 2025), written for `claude-sonnet-5-5`, gives its `tool_search` meta-tool, the tool that discovers other tools, this text:

```python
"description": "Search for available tools that can help with a task. Returns tool definitions for matching tools. Use this when you need a tool but don't have it available yet.",
```

Each sentence has a role. The first says what the tool does, the second says what comes back, and the third states the trigger: Claude needs a tool and doesn't have it available yet.